**Someone left our team, so I reached for `client.organization.users.delete(user_id)` in the Anthropic Python SDK. Is that the right call?**

No, the method is named `remove`. The HTTP verb underneath is DELETE, which makes the guess understandable, but the Python call is `client.organization.users.remove(user_id)`. It sends DELETE /v1/organizations/users/{user_id} and returns a `UserRemoveResponse`.

```python
# client is an Anthropic Python SDK client
result = client.organization.users.remove(user_id)
```

The `client.organization.users` resource has four methods: `retrieve`, `update`, `list` and `remove`. It has no `delete`, and it has no `create` either. Invites are a separate resource, `client.organization.invites`, and that one does have `create` and `delete` methods.